An assertion about the law differs from an assertion about what a document says, and the first kind must carry a tag showing its provenance just as timeline entries do. Limitations periods, tolling events, filing deadlines, discovery cutoffs and privilege determinations all fall under this rule, along with the chronology's Gaps section, Key events section and Theory tie lines, because they are analysis from model knowledge unless sourced. Even a "key event" line needs the tag if it characterizes a fact's legal significance. Anthropic's litigation-legal plugin (anthropics/claude-for-legal) sets this rule in its `/chronology` skill.